`OTEL_RESOURCE_ATTRIBUTES`, the environment variable for adding custom attributes to Claude Code's OpenTelemetry data, generally can't override the standard attributes that Claude Code sets itself. When a custom key matches one of them, such as `user.id`, Claude Code keeps the built-in value in datapoints and events. There are exceptions: `client.platform` and the repository attributes can be replaced with a custom value.